**Replacing tool output with a Claude Code hook**

Swapping a tool's output for different content is something a PostToolUse hook can do in Claude Code. The ability was once restricted to tools from MCP (Model Context Protocol) servers, and it was opened to every tool on April 28, 2026, in version 2.1.121. A hook supplies the replacement in `updatedToolOutput`, nested under `hookSpecificOutput`, which is written `hookSpecificOutput.updatedToolOutput`.